Hive, the Claude marketplace plugin that connects Claude to a Hive workspace, includes finance-related tools in its listing. Two are activation tools: `activateFinanceRetainerAgreement` and `activateFinanceSourceConnection`. One concerns notes: `addFinanceRecordNote`. The other five deal with lines: `addExpenseLine`, `addJournalLine`, `addPurchaseOrderLine`, `addWorksheetLine` and `adjustWorksheetLine`.